Port 8000 is where this Python program listens, so Anthropic can call it only once a public `https://` front sits before it. A TLS-terminating reverse proxy on your own host works; a reverse-tunnel service does not.

```python
from http.server import BaseHTTPRequestHandler, ThreadingHTTPServer


class VerdictHandler(BaseHTTPRequestHandler):
    protocol_version = "HTTP/1.1"  # connection stays open between verdicts

    def do_POST(self):
        # Transcripts can be megabytes; read the whole body.
        self.rfile.read(int(self.headers.get("Content-Length", 0)))
        verdict = b'{"action": "allow"}'
        self.send_response(200)
        self.send_header("Content-Type", "application/json")
        self.send_header("Content-Length", str(len(verdict)))
        self.end_headers()
        self.wfile.write(verdict)


ThreadingHTTPServer(("", 8000), VerdictHandler).serve_forever()
```

The result is an allow-all AI security server for Inference hooks, a Claude Enterprise feature. It verifies no signature, so add verification before enforcing.